Every third-party container at a hiking-trail conditions service gets the same treatment: an engineer pastes in her personal lock-down snippet. With the new tunnel containers, she wonders how much is left to add.

The reference Docker Compose deployment of MCP tunnels on Claude Platform (research preview) arrives hardened. Its three tunnel stack services (`setup`, `cloudflared` and `mcp-proxy`) use images pinned by SHA-256 digest, and each includes:

```yaml
user: "65532:65532"
read_only: true
security_opt:
  - no-new-privileges:true
cap_drop:
  - ALL
```

These lines give a non-root user, a read-only filesystem, disabled privilege escalation and no Linux capabilities. The optional `hello-mcp` sample service lacks them.

She can skip whatever her snippet duplicates, but the comparison remains her job. The file represents one reference approach, and the operator is responsible for adapting it to the organization's security requirements.